Months ago, Owen, a backend developer, logged in to a diagramming tool with his Claude account and let it keep access. He no longer wants it looking up his name and email.

In Sign in with Claude (beta), the action for this is unlinking:

1. Go to Settings > Account in Claude. In the Claude Console, go to Settings > Profile.
2. Find "External apps you signed in to with Claude."
3. Open the menu next to the app and select "Unlink."
4. Click "Unlink" to confirm.

Unlinking stops the app from checking his Claude details again. It doesn't delete his account or data with the diagramming tool, and it doesn't log him out of it. If Owen wants that account deleted, the outcome depends on the app, so he contacts its team.